**Briefing: the sample hiring report in the claude-cookbooks chief of staff agent folder**

Among the Claude Agent SDK recipes in the anthropics/claude-cookbooks repository, the chief of staff agent's folder holds a sample output report at `claude_agent_sdk/chief_of_staff_agent/output_reports/hiring_decision.md`. Its title is "Budget Impact Analysis: Hiring 3 Senior Engineers". It is dated December 4, 2024 and credited to the Chief of Staff of TechStart Inc. That company is fictional, and every figure in the file is made-up sample data.

**Layout.** An executive summary comes first. It states a recommendation and sets current metrics beside post-hiring metrics in a table that covers monthly gross burn, monthly net burn, cash runway and the break-even timeline. Numbered parts follow on total cost, burn rate impact, runway, ROI (return on investment) and alternative options.

**Verdict.** The summary's headline reads "RECOMMENDATION: CONDITIONAL APPROVAL WITH STAGGERED APPROACH". The report calls the three senior hires financially viable and strategically sound for TechStart Inc, but it advises staggered hiring with milestone-based gates to manage risk.

**Preferred option.** Staggering means hiring one engineer per month over three months. The report scores this option 9/10 and labels it the best risk-adjusted approach. It gives four reasons:

- One-time costs are spread out, at $43K per month.
- The initial burn increase is lower, at $22K per month rather than $65K.
- Integration quality is higher.
- The risk profile is lower.

The report also lists $43K of cash savings over two months for this option.